"Hiding what wasn't tried" names a reporting failure in Claude API latency work. It happens when a write-up presents the changes that were measured and stays silent about relevant options that never got a test. A sound report states which options remain untested. The usual layout has room for this: a "What was tried" section covers the options looked at and what happened with each, and a "What's left, and the next step" section follows it.